The ip-legal cold-start interview (anthropics/claude-for-legal) follows the choice of enforcement posture with three drill-down questions. "When do you send a C&D?" asks for the trigger pattern for a cease-and-desist letter in the user's own words. "When do you send a soft letter first?" asks who gets that treatment, such as individuals, small commercial users or sympathetic counterparties. "When do you just file?" suggests repeat infringers, counterparties with known willingness to fight, or situations where the clock is running.